"Modernize – or get left behind" is the title of the opening chapter of Anthropic's Code Modernization Playbook. The chapter argues that a company which decides against re-architecting its software stack pays more than the maintenance cost of technical debt. In the playbook's words, the decision "represents a fundamental threat to your company's competitive advantage," so the chapter treats it as a question about the business as well as about upkeep.